"They cover us if" and "we cover them if" stand in for the word "indemnification" in a contract summary meant for someone outside legal. Such a summary also avoids "notwithstanding," section numbers and quoted defined terms. A colored-dot risk matrix appears only for a stakeholder who has specifically requested one before, and no not-legal-advice caveat is added, since the reader knows who the sender is. These exclusions make up the "What NOT to include" list of `stakeholder-summary`, a skill in the commercial-legal plugin of Anthropic's claude-for-legal repository.